**Q: I assumed tools on the Claude API were read-only lookups. If a shopper types "cancel my order," don't I have to hand off to a person?**

Tools aren't limited to reading. With tool use, a Claude support agent can fetch live data and also act on the customer's behalf. Typical examples are looking up customer information, retrieving order details and canceling orders. In client-side tool use, Claude doesn't execute anything itself: it signals which tool to use and with which arguments, and your application carries out the lookup or the cancellation and returns the result.

Anthropic's cookbook outlines this approach in the "tool use: customer service agent" recipe at https://platform.claude.com/cookbook/tool-use-customer-service-agent. Bringing live data into Claude's responses this way gives customers a more personalized and efficient experience.